**Q: I assumed `web_fetch` would load any link the agent gives it. On self-hosted Claude Managed Agents it returns `url_not_in_prior_context`. Why?**

The assumption is wrong: `web_fetch` in self-hosted Claude Managed Agents only fetches URLs that come from certain sources, and `url_not_in_prior_context` is the error you see when it refuses one on those grounds. The fix is on the client side. Have your client include the URL in a user message to the session.

Should the fetch fail even after that, find out whether the page redirects to a different site. When it does, send the final URL, the one that the redirect ends at, in place of the original.